When a Claude API request written in Java has to carry an undocumented parameter, the method to use depends on where the parameter goes. The Anthropic Java SDK adds a header with `putAdditionalHeader`, a query parameter with `putAdditionalQueryParam`, and a body field with `putAdditionalBodyProperty`, all called on a params builder like that of `MessageCreateParams`. Only the body field below uses `JsonValue` (from `com.anthropic.core`); the other two pass plain strings.

```java
MessageCreateParams params = MessageCreateParams.builder()
    .maxTokens(1024L)
    .addUserMessage("Hello, Claude")
    .model(Model.CLAUDE_OPUS_5_6)
    .putAdditionalHeader("Secret-Header", "42")
    .putAdditionalQueryParam("secret_query_param", "42")
    .putAdditionalBodyProperty("secretProperty", JsonValue.from("42"))
    .build();
```